**Plugin names appearing in Claude Code's OpenTelemetry data**

*Question:* Third-party plugin and skill names started showing up in our OpenTelemetry data from Claude Code. Expected? Can I turn it off?

*Answer:* It is expected from version 2.1.348 onward. That release, dated December 15, 2026, changed the OpenTelemetry cost, token and API request data so that it names third-party plugins and their skills. The change applies when you're signed in to Claude. If you want those names kept out of the exported data, set the `OTEL_LOG_TOOL_DETAILS` environment variable to `0` where Claude Code runs:

```
OTEL_LOG_TOOL_DETAILS=0
```